Setup instructions are being written for two apps at a craft-supplies retailer: a Ruby order dashboard and a PHP help center. Both will call Claude with AWS credentials and AWS Marketplace billing. The first draft lists only the Anthropic SDK for each app, and a reviewer asks whether that is enough.

It isn't. To use Claude Platform on AWS, the Anthropic-operated service on AWS infrastructure, Ruby and PHP each install an AWS SDK package alongside the Anthropic SDK. For Ruby the companion is `aws-sdk-core`:

```bash
gem install anthropic aws-sdk-core
```

For PHP it is `aws/aws-sdk-php`:

```bash
composer require anthropic-ai/sdk aws/aws-sdk-php
```

The clients are then `Anthropic::AWSClient.new` in Ruby, with `AWS` in capitals, and `new Anthropic\Aws\Client()` in PHP. The instructions should add that these no-argument forms need `AWS_REGION` and `ANTHROPIC_AWS_WORKSPACE_ID` in the environment, as neither value has a default.